Plan and Design are the first two stages listed in Anthropic's AI-native SDLC playbook, a guide to the software development lifecycle (SDLC). In Plan, the playbook has Claude synthesize pain points straight from the sources and capture them in a file named intent.md, which is human readable and machine actionable. In Design, requirements and design are compressed into one working session with an agent. That session is guided by standards encoded as skills and versioned in git.